The moment a stream closes, a helpdesk tool for a bicycle shop copies whatever Claude wrote into the customer's ticket. Its developer turned on server-side fallback, the Claude API beta (header `server-side-fallback-2026-07-01`) that retries a refused request on another model, and assumed that every stream now ends in a usable reply. One ticket received half a paragraph that went nowhere.

Fallback does not rule out a refusal. The final stop reason decides what happens to the streamed text, and it arrives in the `message_delta` event, read in Python as `event.delta.stop_reason`. A value of `refusal` means that no model answered, so the text must be discarded instead of saved.

```python
case "message_delta":
    if event.delta.stop_reason == "refusal":
        draft = None  # no model answered
```

The tool should attach the draft to the ticket only after this check.